**Choosing which Claude model a district uses by default**

District technology leaders may prefer to pick the Claude model that serves as the default for their staff. A US K-12 school or district with a Claude for Teachers organization can make that choice centrally, since its admins are able to set a default model for the organization. To do it, an admin goes to Organization settings, the area that holds all of the organization's Enterprise admin controls.